Anthropic's user-safety features for Claude are an added layer: they supplement the model safety efforts that Anthropic already carries out. The company says it is actively investing in these additional features and experimenting with them. Its aim has two parts, which are to provide helpful tools to a wide audience and to do its best to mitigate harm while doing so.